Checkly MCP, the official MCP (Model Context Protocol) server from Checkly, has five tools that deal with test sessions, as shown in its Claude marketplace listing:

- `get-test-session`
- `get-test-session-result`
- `list-test-session-results`
- `list-test-session-result-assets`
- `fetch-test-session-result-asset`

One tool is named for the session itself, two are named for its results, and two are named for the assets of those results.